Supporting every major frontier model in addition to its own makes a company an unusually neutral judge of how each one actually performs. That is how an Anthropic customer story from July 2026 characterized Cursor, whose product is an AI coding agent used to build professional software. The engineer who maintains Cursor's scorecard of models, according to the story, is Nate Schmidt.